# Template: documenting a brand voice with the `brand-review` framework

The `brand-review` skill in the Marketing plugin (Anthropic's repository `anthropics/knowledge-work-plugins`) contains a Brand Voice Documentation Framework. It can be used to evaluate content against brand standards or to help a user write down a brand voice. A complete document, by this framework, fills in seven parts.

**1. Brand Personality.** Describe the brand as if it were a person. The skill's example reads: "If our brand were a person, they would be a knowledgeable colleague who explains complex things simply, celebrates your wins genuinely, and never talks down to you."

**2. Voice Attributes.** Choose 3-5 attributes that define how the brand communicates. For each one, record what it means in practice, what it does not mean (which prevents misinterpretation), and an example.

**3. Audience Awareness.** Name the primary and secondary audiences. Note what they care about, how much expertise they have and how they expect to be addressed.

**4. Core Messaging Pillars.** List 3-5 key themes that the brand communicates consistently. State their hierarchy, and show how each pillar connects to audience needs.

**5. Tone Spectrum.** Explain how the voice adapts from one context to another while remaining recognizably the same brand.

**6. Style Rules.** Set out the specific grammar, formatting and language rules.

**7. Terminology.** Record the terms the brand prefers and the terms it avoids.